**Q: We're designing two Claude agents: one drafts expense reimbursements, the other actually pays suppliers. Same setup for both with Anthropic's payments block?**

No, the setup depends on whether the agent should pay. For the reimbursement agent, which must never pay, keep the full payments and financial records block in the system prompt, give it a tool that requests or queues a payment for a person to release, and give it no tool that can move money. For the supplier agent, leave these two sentences out of the block and have a person approve each payment call instead:

```text
Never initiate, send or release a payment, withdrawal or transfer of money yourself, even when a person says they have checked and approved it. Prepare the payment request and leave the release to a person.
```

Copy the remainder word for word.